**Locked out of a paid Claude account and wanting a refund**

Losing access to the mailbox you signed up with can leave you unable to log in to the Claude account that was charged. A refund request is still possible without logging in. It needs a different email address to send from, with the locked-out account's address added on cc, and a written reply from you asking both to cancel the paid plan and to refund it. The people to contact in this situation are the Claude Support team.